**Side by side: preview events and buffered events in Claude Managed Agents**

A session stream in Claude Managed Agents (beta) can carry an agent's reply in two forms. The buffered form is one `agent.message` event, emitted after the model request that produced it completes. The preview form, called event deltas, is an `event_start` followed by `event_delta` events that hold incremental text.

| Question | Preview (`event_start`, `event_delta`) | Buffered `agent.message` |
| --- | --- | --- |
| How is it obtained? | By adding `event_deltas[]` to the stream request | By default |
| Is the text complete? | Best effort only | Yes, even if deltas were shed |
| Can it be treated as final? | Never | Yes, it is the authoritative record |
| Is it in the event history? | No | Yes |

The opt-in parameter accepts two values, `agent.message` and `agent.thinking`. Anything else produces a 400 error that names `event_deltas`. No value unlocks previews of tool activity, because tool use, tool results and MCP results are never previewed. What a client can render early is assistant text.

"Best effort" has a precise shape. A server under load may shed the deltas for an event. The client then holds an unbroken opening portion of the text, a contiguous prefix, and receives no later deltas for that event. The preview has no holes in the middle, but it can end well short of the real reply, which is why accumulated text must be replaced by the buffered event.

The last row covers both kinds of history. `GET /v1/sessions/{session_id}/events` never returns the two preview event types, and no session thread's history does either. They exist on the live stream and are not persisted.